Assigning, updating and unassigning a calling plan for a Zoom Phone user do not share one resource name in their granular OAuth scopes. The first two actions use `calling_plan`, while unassigning uses `users_calling_plan`. In that order, the unsuffixed scopes are:

```
phone:write:calling_plan
phone:update:calling_plan
phone:delete:users_calling_plan
```

Each can also end in `:admin` or `:master`, as shown in the granular scopes reference of the partner-built Zoom plugin in Anthropic's knowledge-work-plugins repository.